**Finding what an RBAC Role grants in the Claude API**

Which permissions does a given RBAC Role grant? In the Claude API, that question is answered by taking the path for a single role, `/v1/organizations/rbac_roles/{rbac_role_id}`, adding the segment `/permissions`, and sending a `GET` request with the role's ID filled in:

```
GET /v1/organizations/rbac_roles/{rbac_role_id}/permissions
```

This organization endpoint goes by the name List RBAC Role Permissions.